`cacheScope` is a required field of `ListToolsResult`, the result of the `tools/list` method in the Model Context Protocol (MCP) 2026-07-28 schema. It indicates the intended scope of the cached response and accepts exactly two values, `"public"` and `"private"`. The pair is analogous to `Cache-Control: public` and `Cache-Control: private` in HTTP.

```typescript
cacheScope: "public" | "private";
```